What can a stranger touch in a chat application without an account, or without the recipient of a message tapping anything? A security analyst at a messaging startup has been asked exactly this. The early reachability audit, the second stage of the attack surface analysis in the Claude Security plugin for Claude Code, is aimed at the question. It looks for sensitive code that an attacker can reach before login, or without the victim doing anything.

The result is a ranked inventory that separates what must run early from what does so by accident. With it, the analyst can tell code that has to execute at that point apart from code that is exposed there for no intended reason. She can ask for this stage alone, and its report, full lists and evidence land in the stage's own folder.